After a town-hall call ends, a community organiser wants to see how attendees voted. The volunteer building the export has been adding `:master` to every permission so far, and now wonders why this one has no such version on the list.

The endpoint in question is "List past meeting's poll results". The partner-built Zoom plugin for Claude keeps a granular scopes reference, `granular-scopes.md`, which pairs Zoom API endpoints with their OAuth permission strings. For this endpoint it shows just two:

```
meeting:read:list_poll_results
meeting:read:list_poll_results:admin
```

It is the exception in the Polls table. Creating, getting, updating, deleting, listing and batch-creating polls each have a `:master` scope listed, while past poll results are the only entry there without one. The volunteer should pick between the unsuffixed form and the `:admin` form.